**Q: If I got the region wrong when signing, the API would tell me so, wouldn't it? I only see a signature rejection, so I've been blaming my keys.**

It wouldn't tell you. On Claude Platform on AWS, a wrong region in the AWS SigV4 signature produces a generic signature-rejection error with no specific diagnostic, and a wrong service name does the same. Check both before blaming your keys:

- The SigV4 service name has to be `aws-external-anthropic`.
- The signing region has to match the region in the endpoint URL, whose hostname is `aws-external-anthropic.{region}.api.aws`.

In cURL, both sit in the `--aws-sigv4` value, formatted `aws:amz:<region>:<service>`. A request to `aws-external-anthropic.us-east-2.api.aws` is signed with `aws:amz:us-east-2:aws-external-anthropic`.